**Decision guide: what to check for each symptom in a Zoom Video SDK iOS app**

The checks below are the ones recommended by the "iOS Common Issues" guide in the Video SDK skill of the Zoom plugin, a partner-built Claude plugin for Zoom integrations in Anthropic's knowledge-work-plugins GitHub repository. Find the symptom, then run its checks.

**Is the trouble in the binary, at build time or at runtime?** Confirm that framework embedding and signing are set up correctly. Then reconcile the architecture slices (the builds for each processor architecture that a binary contains) and the requirements of the deployment target (the minimum operating system version that the app supports).

**Does the join fail with a token or auth error?** Validate who issued the token, when it expires, and whether it is paired with the Video SDK key. Make sure as well that the backend and the app draw on the same environment and project credentials.

**Do the media controls appear stuck?** Look at the delegate, which is the app object that receives callbacks from the SDK. Verify the sequence of its callbacks and the app's state transitions. Confirm also that the camera and microphone permission prompts were accepted.

**Have the participant list or the video tiles fallen out of sync?** Rebuild the user interface from delegate events instead of relying on cached arrays alone. Add handling for reconnects and for the app's moves between foreground and background.

Two of the four branches, stuck controls and desynced tiles, lead to the delegate and to app transitions. The other two lead to configuration, which means credentials for a failed join, and embedding, signing, slices and deployment target for a binary issue.